**Q: As a registered patent agent, my understanding is that ip-legal treats my privilege as covering USPTO patent prosecution but not trademark or contract work. Is that accurate?**

Yes, that is the position stated in the cold-start-interview skill of the ip-legal plugin, in Anthropic's claude-for-legal repository. According to the skill, a registered patent agent's client communications on matters "reasonably necessary and incident" to the prosecution of patents before the USPTO carry the federal patent agent-client privilege recognized in *In re Queen's University at Kingston*. The skill says the privilege does not reach anything outside USPTO practice, and it lists trademark, copyright, open source (OSS), trade secret, contracts and general advice. It describes this boundary to the user in these words: "This isn't a cautious default; it's the actual scope of the privilege."